# Worked example: updating a Windows fleet of Claude Desktop 3P installs

An administrator runs a third-party (3P) deployment of Claude Desktop on Windows and updates devices from v1.30096.5 to v1.32885.1 (2026-08-18). Afterwards she investigates four observations.

**A cleanup script misses new sessions.** The script matches folders by the `local_` prefix. Version 1.32352.0 (2026-08-17) gave new Cowork sessions much shorter folder names, making paths less likely to exceed Windows path-length limits, while existing sessions kept their folders. She extends the script to match the new names too. Version 1.32885.1 also placed the Claude Code transcripts of new Cowork sessions under a short fixed folder name, once bundled Claude Code 2.1.234 supported it, and again left existing sessions unchanged.

**Package installs now reach the internal mirror.** The mirror is listed in `coworkEgressAllowedHosts` with a `:port` suffix. Shell commands and package installs in Cowork sessions previously could not reach a port-scoped host at all. Version 1.32352.0 made the suffix apply to them.

**Required plugins show up in Code sessions.** She had configured a marketplace in `allowedPluginMarketplaces` (beta) with Cowork in mind. Version 1.32352.0 extended admin-configured marketplaces, including their automatically installed and required plugins, to Code sessions as well as Cowork, so this is expected.

**Some plugins vanished from devices.** After the update she deleted the organization plugins endpoint from the configuration. Version 1.32885.1 changed organization plugin delivery so that removing this endpoint removes the plugins it had installed from members' devices, matching what already happened when a plugin marketplace was removed.